**SEP-2133: Extensions**

SEP-2133, titled "Extensions", is a Standards Track proposal for the Model Context Protocol (MCP). Peter Alexander authored it, it was created on 2025-01-21, and it was submitted as PR #2133 in the `modelcontextprotocol/modelcontextprotocol` repository. The proposal has reached Final status and is preserved as a historical record of the design as it was accepted. Protocol changes made after finalization do not appear in it, so the authoritative requirements are those in the current MCP specification and its changelog.